**Should I just mark every tool `strict: true` on Claude Sonnet 5.6 and be done with it?**

No. On Claude Sonnet 5.6, apply `strict: true`, the flag that enables strict tool use in the Messages API, only to the tools that need it. A typical case is a tool you used to force with `tool_choice` and now call under `{"type": "auto"}`.

A blanket approach also runs into a hard limit: the MCP, computer use and browser use toolsets don't accept `strict: true`. If you add the flag in a Python loop such as `[{**tool, "strict": True} for tool in tools]`, make sure the list you loop over contains none of those three toolsets, and only tools that need strictness.